What should happen to a statement in Claude's finished answer that no quote backs up? It has to be withdrawn. A prompt can set this up by having Claude write first and then search for a quote that supports every claim, one at a time, retracting each claim that comes up empty. What remains is a response whose claims are tied to quoted text, though hallucinations can still slip through. The procedure is post-generation claim verification, one form of the verify-with-citations strategy.